# Troubleshooting server-side compaction in the Claude API

Server-side compaction is a beta feature that lets an agent replace older messages with a summary from Claude. A request with the `compaction` setting is answered with a single compaction block, containing the summary in plain text, instead of a normal reply.

**The summary request returned no usable summary.**
Summaries don't always come back, so read `stop_reason` before using the block:

- `"compaction"`: the block is ready to use.
- `"max_tokens"`: the summary was cut off. Repeat the summary request with a larger `max_tokens`.
- Any other value: keep the conversation as it is, and request a summary again after the next response.

If the same reason comes back again, Anthropic's documentation lists what to do for each one.

**The API rejects the block on a later request.**
Check whether your code altered it. The block carries a signature, and the API refuses a modified block. Send it back exactly as you received it.

**The beta header appears only on the summary request.**
The header `compact-2026-09-04` turns the feature on, and it belongs on the summary request and on every request after it, because all of those later requests carry the compaction block.

**Claude can't read a file the agent sent earlier.**
Images and documents in the old messages don't survive compaction, since the summary is plain text. If the agent sent a PDF of survey results early in its task and now needs Claude to read a chart from it, the next request has to include that PDF again.